# Bond Futures Basis Analysis in the LSEG Financial Analytics Plugin

The LSEG Financial Analytics Plugin is a partner-built plugin kept in Anthropic's GitHub repository anthropics/financial-services. One of its eight commands, `/analyze-bond-basis`, examines the bond futures basis. The command prices the future, identifies the cheapest-to-deliver bond (abbreviated CTD), computes the gross basis, the net basis and the implied repo rate, and assesses whether a basis trade opportunity exists.

Two kinds of resource support this work. The numbers come from LSEG tools for bond future pricing, bond pricing, yield curves and historical data. The domain knowledge sits elsewhere: for basis mechanics and trading strategies, the command refers Claude to a skill named `bond-futures-basis`.

The workflow has seven steps, taken in order. Claude gathers input from the user, prices the bond future, and then prices the CTD bond. The fourth step computes the implied repo rate. The fifth tracks the historical basis, the sixth adds sovereign credit context, and the seventh synthesizes the report.

That report has five components: a summary table for the future, analytics for the CTD bond, a basis calculation table, historical context, and a trade recommendation. The basis calculation table shows gross and net basis and sets implied repo against market repo. The recommendation takes one of three values: long basis, short basis or neutral. The order of presentation differs from the order of work. The command instructs Claude to open with the basis trade assessment and the implied repo comparison, and to place the detailed analytics tables after them.